**My coworker in another group already uses self-hosted Claude Managed Agents. Do I have to file my own request with Anthropic?**

That depends on which Claude Console organization you belong to. If you're a member of an organization that already has access, you don't need a new request: sign in to the Claude Console at platform.claude.com and switch to that organization.

If none of your organizations has access, the request goes to your Anthropic account team. So ask your coworker which Console organization they use, and check whether you're a member of it before contacting anyone.